Zero formula errors is the condition a discounted cash flow (DCF) Excel model must meet before handoff, and it is confirmed when `status` comes back as `"success"` from this command:

```
python recalc.py model.xlsx 30
```

An `"errors_found"` status starts a loop: look at `error_summary`, consult TROUBLESHOOTING.md, correct the errors, and re-run `recalc.py`. Claude is given this mandatory procedure by the dcf-model skill in Anthropic's anthropics/financial-services GitHub repository.